**Q: What's a constitutional classifier, and does it actually work?**

In Anthropic's "Zero Trust for AI Agents" guide, constitutional classifiers are AI-based systems that scan prompts and responses for manipulation attempts. The guide presents them as an additional detection layer against prompt injection, used along with input isolation (treating all natural-language input as untrusted) and a reduced attack surface.

On effectiveness, the guide reports that Anthropic's approach blocked 95% of jailbreak attempts in testing. It also says this came with a minimal increase in over-refusal rates, meaning the rate at which acceptable requests get refused. The 95% figure is Anthropic's own result from testing, as the guide reports it.